Two developers at an events agency disagree. One is building a nightly job that calls Zoom with nobody at the keyboard; the other is building a feature where each organizer links a personal Zoom account. They wonder whether both projects should sign in the same way.

According to the Authentication Guide in the Zoom plugin (`partner-built/zoom-plugin` in Anthropic's `knowledge-work-plugins` repository), they should use different methods. The guide recommends Server-to-Server OAuth for backend services that don't need user interaction, which fits the nightly job. User OAuth 2.0 is for applications that act on behalf of individual users, which fits the organizer feature, because each user grants permission through Zoom's authorization page. The deciding question is whether the code acts for a particular user or runs as backend automation.